**How to add a tool or change effort partway through a long Claude API agent session**

Adding a tool or switching effort can force a request to rewrite its prompt cache, the stored prefix that later requests read. These steps limit the cost in a session that uses compaction, which summarizes context past a token trigger.

1. **Queue the changes.** Anthropic's August 2026 triage agent ran on Claude Sonnet 5 with the 5-minute cache. Moving from low to default effort and adding one tool, at requests 12 and 17, brought a session to $0.95. A session at default effort with no changes cost $0.81.
2. **Leave the compacting request alone.** When both changes went on the request that triggered compaction, its summarization pass wrote 81,000 tokens to the cache rather than reading them. The pass cost $0.21 instead of $0.04, and the session $0.92.
3. **Apply everything on the next request.** Both changes together, right after the first compaction, gave $0.75 per session.
4. **Check that the edit is accepted.** Prefix checks on returned thinking blocks can reject it. In November 2026, on Claude Opus 5.5 and Claude Fable 5.2 with adaptive thinking and `prefix_mismatch_behavior` set to `"error"`, an uncompacted conversation got a 400 error for a tool added to `tools`, for a reworded system prompt, and for a text block removed from an earlier user turn. The first two edits failed after a compaction as well.
5. **Price the break for the model and prompt size in use.** Claude Haiku 5.5 charges long context prices above 100,000 prompt tokens. On a 101,000-token conversation with no tools in October 2026, the prompt side of a cache read cost $0.005 at list prices, compared with $0.052 for a top-level effort change and $0.063 for a system prompt edit.